# Worked example: sorting the findings from a two-model Claude conversation

A support bot on the Claude API runs on Claude Fable 5.1 and hands some turns to an older model that cannot read Fable 5.1's `thinking` blocks. Each block has a signature that records the model that produced it and the conversation before it. On replay the API runs a model check (can this model read the block?) and then a prefix check (is the earlier conversation unchanged?). The team runs two preserved-thinking migration tools: the probe, which reports what the API did, and `prefix_diff.py`, which compares pairs of requests.

**Finding 1: `model_switch=A->B` in the diff.** The script prints this on the pair where the `model` field changed. It never prints a model change as a MISMATCH, so this line only marks where routing happened.

**Finding 2: `model_drops=N` on the older model's turns.** These count `model_binding_mismatch` entries. The probe totals them per conversation as `model_drop_turns` and keeps them out of the prefix-break count. The team files them as *reasoning lost by routing*, with conversations and turns affected, so the owner can decide on the route. No history edit is called for.

**Finding 3: a flagged pair where `system` differs.** This may be the other shape a switch can produce, an edit triggered by the switch, and only that shape is a harness bug. It still needs checking. `prefix_diff.py` passes a round trip through a model that doesn't run the prefix check, recognized by its Claude API ID, when the return undoes the `system` or `tools` change. Beyond that case it doesn't know which models read each other's blocks. It flags the first switch, and any return that replays new blocks from the other model, even when the API accepts them. The team confirms the pair with the probe before opening a bug.